**Questions New Users Ask About Getting Claude Tag**

Claude Tag lets a team work with Claude in its channels and threads. These answers cover what has to be true before that work can start and where to go for guidance.

**What has to happen before Claude Tag can join one of our channels?**
It has to be installed in your team's workspace. Installation comes first, and joining channels in that workspace depends on it.

**Once it is installed, can everyone use it?**
That depends on the organization. Some limit Claude Tag to certain roles. If you tag it and an access message comes back, your admin is the person to ask.

**Whose account does Claude use in a channel?**
Its own. Claude Tag has a separate account in the channel, and the tools it can use are those your team has connected there.

**I was just given access. Where do I learn to use it?**
The Claude Academy course "Introduction to Claude Tag" is aimed at knowledge workers in exactly that position. It shows how to hand Claude work, how to check what comes back, and how to make Claude more useful for the team as time goes on.

**I am the one who has to set it up for my organization. Is that course my first stop?**
No. People responsible for setting Claude Tag up for others should begin with the admin setup guide.